For a team standardized on Opus, four model IDs can be served at Priority Tier on the Claude API's Messages API: `claude-opus-4-5-20251101`, `claude-opus-4-6`, `claude-opus-4-7`, and `claude-opus-4-8`. They correspond to Claude Opus 4.5, 4.6, 4.7, and 4.8. Prioritized handling still requires a capacity commitment bought before sales ended, and each commitment names a single version. These four make up the Opus portion of the models supported by the legacy service tiers feature.